**Q: Naming rules for MCP tools? I wanted to call one "Export Data, v2".**

That name has spaces and a comma, which tool names SHOULD NOT contain. The Model Context Protocol (MCP) specification version 2026-07-28 says a tool name SHOULD be 1 to 128 characters long, inclusive, and SHOULD be treated as case-sensitive. The only allowed characters SHOULD be ASCII letters (A-Z, a-z), digits (0-9), underscore, hyphen and dot, with other special characters left out.

Valid examples are `getUser`, `DATA_EXPORT_v2` and `admin.tools.list`. If you want a friendlier label for people to see, put it in the tool definition's optional `title` field, which is the human-readable display name.